**Q: I've shipped with the native Zoom Meeting SDK before and am now on the Unreal wrapper. My assumption is that the wrapper's own docs come first and the native reference second. Is that what the Zoom plugin for Claude recommends?**

Yes, with a condition on the second step. The plugin's `references/unreal.md` file, part of its Meeting SDK skill in Anthropic's `knowledge-work-plugins` repository, says: "Treat wrapper docs as wrapper behavior source of truth first." It then advises cross-checking base semantics against the native Meeting SDK reference "where wrapper notes indicate parity."

In practice, you look up a method's behavior in the Unreal wrapper documentation first. The native reference is the second check, and the advice to consult it applies where the wrapper's notes say that the wrapper matches the native SDK.